# Decision guide: fitting Renewal Watcher to your contracts

Renewal Watcher is Anthropic's Managed Agent cookbook for `POST /v1/agents` in anthropics/claude-for-legal, paired with the commercial-legal plugin and sharing its origin with the `renewal-watcher` Claude Code agent and the `renewal-tracker` skill. Its README labels it a cookbook, not a product, so its defaults are meant to be adapted. Three choices follow.

**Where do signed agreements live?** The template assumes Ironclad as the CLM (contract lifecycle management system) of record because the paired plugin does. Other teams should swap the MCP (Model Context Protocol) endpoint.

- *Ironclad:* keep the default, `IRONCLAD_MCP_URL`.
- *iManage:* set `imanage` to `default_config: { enabled: true }` in `agent.yaml` and in `subagents/repo-reader.yaml`, then set `IMANAGE_MCP_URL`.
- *A Google Drive folder:* rely on `gdrive` and the fallback search path of the `repo-reader` worker.
- *A CLM with no public MCP, such as Agiloft or Conga:* wire a custom connector and update the MCP server block.

**How long is the renewal cycle?** The `deadline-calculator` worker sorts deadlines into default lookahead tiers of overdue / 30 / 60 / 90 / 180 days. Adjust them if the cycle is shorter, as with SaaS order forms under one year, or longer, as with multi-year enterprise MSAs (master services agreements) that have 12-month notice windows. The change belongs in two places: the tier thresholds in the deadline-calculator prompt and the corresponding sections of `alert-writer.yaml`.

**How often should it run?** Weekly is the default. High-volume teams should run it daily, and small teams can run it monthly. The cookbook does not schedule itself, so whichever cadence you pick is configured in your own workflow engine.